Steel prices have just hit a high, and a private equity analyst valuing a producer suspects that projecting this year's profits forward would overstate what the business is worth. The dcf-model skill in Anthropic's financial-services repository, which guides the construction of discounted cash flow (DCF) models, lists cyclical companies as a variation with four recommendations. The model should run through the economic cycle. Margins should be normalized at mid-cycle. Both trough and peak scenarios should be considered. Beta, an input to the cost of equity on the model's cost of capital sheet, should be adjusted for cyclicality. Applied to the steel producer, this means replacing the current high margin with a mid-cycle figure, then examining what the valuation looks like at the bottom and at the top of the cycle.